**Is this order legal for the Claude API `messages` list: user, system, user? I want to slip an operator note between two user turns.**

No. A mid-conversation system message, meaning a `{"role": "system", ...}` entry inside `messages`, has placement rules, and that order breaks the rule about what comes next. The entry must be the last item in `messages`, or an `assistant` turn must follow it. A user turn directly after it fits neither case.

What comes before is also restricted. The entry must follow a user message, or an `assistant` message that ends in server-tool use, and it cannot be `messages[0]`.

So user, system is valid, and so is user, system, assistant. These rules apply on models that support the feature; a model without support returns a 400.